A brand manager whose company holds an enterprise account with Magnific, the AI creative platform, asks his account contact which model runs the assistant by default and why that one was picked.

In July 2026 Magnific made Claude Opus the default for enterprise users of its main agents. Two kinds of evidence led to the decision. In Magnific's blind human evaluations, where evaluators score a fixed set of creative tasks, Claude Opus led on complex creative tasks. In production, it called tools more reliably and held closer to briefs.

The switch itself was a configuration change, because every Magnific team calls models through an internal AI gateway. Anthropic's case study on Magnific says Claude Opus 5.5 and Sonnet 5.5 now power the agent and Spaces, Magnific's node-based creative canvas.